An engineer at a real-estate marketplace runs one self-hosted Claude Managed Agents server on AWS and is setting up a second on Azure. He wants the secrets that the server creates to be easy to spot by name, and he plans to copy the value `listings/` from the AWS configuration.

That value is `secret_store.prefix` (`CMA_SECRET_STORE__PREFIX`), the start of the name of every secret that the server creates. It is required whenever `secret_store.type` selects a secret manager for vault credentials, and its last character depends on the type:

| `secret_store.type` | Prefix must end with |
| --- | --- |
| `aws_secrets_manager` | `/` |
| `hashicorp_vault` | `/` |
| `gcp_secret_manager` | `-` or `_` |
| `azure_key_vault` | `-` |

The AWS value therefore does not carry over, and the Azure server needs a trailing hyphen:

```yaml
secret_store:
  type: azure_key_vault
  prefix: listings-
  vault_url: https://my-vault.vault.azure.net
```